The job that an operations engineer at an energy company wrote to fetch plugin archives logs only "400" or "403" when it fails, which tells her little. The Download Plugin Version Archive endpoint of Anthropic's Plugins API, available to Claude Enterprise organizations, puts a more specific code in the response body at `error.details.error_code`. Three values are specific to this endpoint:

- `cmek_key_disabled`, with HTTP status 400
- `cmek_key_network_blocked`, with HTTP status 400
- `sandbox_egress_restricted`, with HTTP status 403

Because two of them share status 400, the status alone cannot separate them, so her job should log the `error_code` field too. The endpoint can also return the general HTTP errors, which her handler needs to cover alongside these three.